Payer expertise that builds up in a Slack channel, rather than staying in a single person's head, is how Anthropic's article of September 14, 2026 describes the end of a knowledge silo at Medallion, a provider credentialing, licensing, and payer enrollment company. Engineers there post questions about payer rules in Slack and receive answers based on unstructured internal resources, historical data, and earlier responses from experts. The teammate supplying those answers is Claude Tag (beta).